**Getting rid of the sidebar in Claude**

*I'm sure there's a setting somewhere to switch off Claude's sidebar permanently, but I've been through the menus and can't spot it. What am I missing?*

You haven't overlooked anything. Completely disabling the sidebar in the Claude app is not currently possible. What you can do is close it: click the button at the top left of the sidebar and it closes. The same button opens it, so click it again whenever you want the sidebar back. Closing it this way is the option to use when you want it out of view.